`"$defaults"` is a literal string that goes in the `autoMode.environment` array of Claude Code's settings. Including it keeps the default environment entries for the auto mode classifier alongside the ones you write, and it can sit anywhere in the array. This example retains the defaults and adds an organization's repos, buckets, domains, and services:

```json
{
  "autoMode": {
    "environment": [
      "$defaults",
      "Source control: github.example.com/acme-corp and all repos under it",
      "Trusted cloud buckets: s3://acme-build-artifacts, gs://acme-ml-datasets",
      "Trusted internal domains: *.corp.example.com, api.internal.example.com",
      "Key internal services: Jenkins at ci.example.com, Artifactory at artifacts.example.com"
    ]
  }
}
```